**Q: How do I see what my teams are spending and which tools they're running in Cowork?**

Use OpenTelemetry. Anthropic added OpenTelemetry support in its February 24, 2026 Cowork update, and it lets admins track three things across their teams: usage, costs, and tool activity. Spending falls under cost tracking, and the tools in use fall under tool activity. The support was announced alongside other admin-facing changes in that release, including the unified "Customize" menu for managing plugins, skills, and connectors in one place, and added control over which plugins each team can access.